Luis runs a small online bakery and wrote an MCP server so an assistant can fill a customer's cart. His `add_item()` tool assumes one invisible cart per connection, and he wants a sturdier design.

The state-handle pattern from SEP-2567, a Model Context Protocol proposal created on 2026-03-11, fits his case. A state handle is an ID that the server mints and the model carries forward. The server stops tying the cart to the session and exposes a tool that creates it:

```
create_basket()            // returns a basket_id
add_item(basket_id, ...)   // uses that basket_id
```

The model calls `create_basket()` first, receives a `basket_id`, and passes that value to each later `add_item(basket_id, ...)` call. Luis's server looks up the basket by the ID it is given.